**How to set an organization member's role to `user` with curl**

This walkthrough uses Update User, an endpoint in the Claude API's beta organization reference that changes a member's organization role.

1. Put the member's ID in `USER_ID`. It fills the `user_id` path parameter, a string that identifies the User being updated.
2. Put your credential in `ANTHROPIC_API_KEY`; it travels as a bearer token in the `Authorization` header.
3. Send the request with a JSON body containing the new role:

```bash
curl https://api.anthropic.com/v1/organizations/users/$USER_ID \
    -H 'Content-Type: application/json' \
    -H 'anthropic-version: 2026-10-21' \
    -H "Authorization: Bearer $ANTHROPIC_API_KEY" \
    -d '{
          "role": "user"
        }'
```

The `anthropic-version` header is an optional string, and this call sets it to `2026-10-21`.

4. Read the result. A successful call answers with HTTP 200 and a `BetaOrganizationUser` object. A sample of its shape:

```json
{
  "id": "user_01WxYzAbCdEfGhJkMnPqRsTu",
  "added_at": "2024-10-30T23:58:27.427722Z",
  "email": "user@example.com",
  "name": "Jane Doe",
  "role": "admin",
  "type": "user"
}
```

The object reports the member's `id`, an `added_at` timestamp, `email`, `name` and `role`, along with a `type` field set to `"user"`. The sample shows `"role": "admin"`, but `admin` is not a value you can send in the request body; Console and API organizations cannot have it assigned through the API.